A skeptical senior counsel wants a quick way to test whether a freshly configured assistant judges risk the way he does. The cold-start-interview skill of the product-legal plugin, in Anthropic's claude-for-legal repository, has Claude suggest a specific first run: take one question from a product manager that he has already answered and put it through `/is-this-a-problem`.

```
/product-legal:is-this-a-problem
```

That skill gives a fast triage verdict of fine, needs a real look, or stop. Since he already knows what he told the product manager, he can see whether the plugin's answer matches how he calibrated it. If the result feels too cautious or too loose, the skill says the fix is usually in the configuration, where the risk calibration tables are among the most-tuned settings. Alternatively, he can describe what is on his plate and let Claude pick a first task.